A community radio station has merged years of programme logs into one 620 MB PDF, hoping that Claude can answer listeners' questions about past shows. Two other teams at the station plan to store their own documents too.

The Files API on Claude Platform, which holds uploads for use in Messages API requests, has two capacity limits. A single file can be at most 500 MB, so the merged PDF is too big and has to be split, for instance by year. Total storage is 1 TB per organization, which means teams within the same organization share that allowance.

With the TypeScript SDK (0.119.0 or later, no beta header), the developer can review what is stored and how big each file is:

```typescript
for await (const f of client.files.list()) {
  console.log(`${f.id}: ${f.filename} (${f.size_bytes} bytes)`);
}
```

Amazon Bedrock and Google Vertex AI do not offer the Files API.